A site reliability lead at an online retailer is weighing a tool that sets up help for an on-call rotation. Her worry is that it was built by people who mostly watch build pipelines, and that it will sort her payment outages into categories meant for broken builds.

The GitHub repository anthropics/oncall-kit includes an example aimed at that doubt. The directory `examples/run1-webshop` holds a complete, fictional setup run for a `#checkout-oncall` channel at a made-up web shop. Its README says the run is a payments and checkout on-call, deliberately not CI, to show that the kit discovers a team's own failure classes rather than assuming CI's. In the fictional run, the final classes were `card-declines`, `webhook-lag` and `checkout-latency`. She can open that directory and read the artifacts that the setup phases produced.